To put tags on a single Zoom Room or take them off, an integration uses the room's ID in a Zoom Rooms API path under `https://api.zoom.us/v2`:

```
PATCH  /rooms/{roomId}/tags
DELETE /rooms/{roomId}/tags
```

The `DELETE` here un-assigns tags from that room, while deleting a tag itself is a separate call, `DELETE /rooms/tags/{tagId}`. The Zoom plugin for Claude records the assigning operation in `rooms.md` as `AssignTagsToAZoomRoom` and the un-assigning one as `unassignZoomRoomTag`.